**One client message per HTTP request**

Suppose a Model Context Protocol (MCP) client has three JSON-RPC requests to send over Streamable HTTP in revision 2026-07-28. It cannot combine them in one body, because a body is limited to a single request or notification. It also never transmits a JSON-RPC response, which the transport forbids to clients with a MUST NOT. The three requests therefore travel separately, each as its own new HTTP POST to the server's single path, the MCP endpoint.